The Astravue App for Claude offers bulk tools, whose names start with `astravue_bulk_`:

```
astravue_bulk_create_tasks
astravue_bulk_update_tasks
astravue_bulk_delete_tasks
astravue_bulk_create_tags
```

Three of these four concern tasks, covering creation, updating, and deletion. The remaining one concerns tags and covers creation. All four appear in the tool list on the app's Claude marketplace page.